**My plan for our seasonal reporting agent is to archive its schedule in January and edit and revive it in November. Sensible?**

Use pause for that, because archiving can't be reversed. In Claude Managed Agents (beta), a scheduled deployment runs an agent on a cron schedule, and archiving one is terminal: the schedule ends and the deployment can no longer be modified. The Python SDK call looks like this:

```python
client.beta.deployments.archive(deployment.id)
```

Reserve it for deployments you are finished with permanently. For a seasonal break, `client.beta.deployments.pause(deployment.id)` suppresses the scheduled triggers, and `client.beta.deployments.unpause(deployment.id)` picks the schedule back up from its next occurrence, without backfilling the triggers missed in between.